With one sprint to spend on getting more visitors to become paying customers, a UX designer at an online course platform must choose among five screens that all seem imperfect.

The metrics-review skill, in the product-management plugin of Anthropic's knowledge-work-plugins repository, gives four steps for using conversion data, where conversion is the percentage of users who move from one stage to the next. Map the full funnel and measure conversion at each step. Identify the biggest drop-off points, because these are the highest-leverage improvement opportunities. Segment conversion by source, plan and user type, since different segments convert very differently. Track conversion over time to see whether it improves as the experience is iterated on. The designer would pick the screen where the most people fall away, check which segments drop there, and watch the rate after shipping changes.